Ranking leads from an empty CRM would produce an empty list, so a HubSpot portal is counted before `lead-triage` is used as an onboarding demonstration. A single `search_crm_objects` call limited to 1 result gives the count in `total`. At zero, the owner gets a one-line explanation and an offer to begin HubSpot's own setup through `manage_onboarding` (action `SET_GOAL`); the recipe then waits for contacts unless the owner prefers to paste a lead list. Anthropic's Small Business plugin gives Claude this procedure in its `smb-onboard` skill.